To give Claude only the material a question needs, an application can first split a document into smaller sections, known as chunks, as a preprocessing step. When a user's question arrives, the application looks up which chunks are relevant and puts just those into Claude's prompt, leaving the rest out. Splitting ahead of time and selecting per question is how Retrieval Augmented Generation (RAG) operates.